Run names, phase names and descriptions in Claude Managed Agents (beta) dynamic workflows have length limits that the server sets. The name of a workflow run, which is one execution of a workflow started by the agent, is cut to 64 characters. A phase name is cut to the same 64 characters. Descriptions are allowed more room and are cut to 256 characters. None of these lengths is configurable.